**What kinds of prompts make Claude actually search the web?**

*Web search tool is attached. What triggers it?*

On models that support the Claude API's web search tool, such as `claude-opus-5-6`, Claude searches when a good answer hinges on information that is current, that changes, or that lies outside its training data. Four kinds of request fit:

- Questions on recent events, news or announcements.
- Requests for live figures: prices, rates, scores or statistics.
- Questions on particular organizations, people or products whose details may have shifted.
- Direct instructions to search or to look something up.

A prompt asking for today's AAPL share price falls in the second group, and "look up this company's latest announcement" matches both the first and the last.